**Layout of the Server Card section in the MCP Inspector**

The **Server Card** section of **Connection Info** in the MCP Inspector web client puts a table first, and that table lists every difference between the card and the live connection. A Server Card is a static JSON document describing a remote MCP server, and wherever it disagrees with the running server, the live value is authoritative. Under the table come the card's own details: source, name, title, version, description, remotes and extensions info. The section exists for Streamable HTTP and SSE connections, from Inspector 2.21.0 onward.